**Q: On Linux, can I just drop Claude Desktop policy keys into the Claude Code managed settings file I already have?**

No, those are two separate files. Claude Desktop reads its policy on Linux from `/etc/claude-desktop/managed-settings.json`, where the policy keys sit in a JSON object. Claude Code's managed settings file is a different one. Ownership and permissions matter for the Desktop policy file: it must be owned by root, and Desktop refuses it when anyone besides root has write access to the file or to the folder containing it. A policy with a single key, using a placeholder organization ID, looks like this:

```json
{
  "forceLoginOrgUUID": "xxxxxxxx-xxxx-xxxx-xxxx-xxxxxxxxxxxx"
}
```